**My create request came back almost instantly. Can Claude really have read 40 transcripts that fast?**

It hasn't done the work yet. Dreams in Claude Managed Agents (research preview on the Claude API) are asynchronous memory curation jobs, so the create response describes a job that has just been accepted. You receive the full `dream` resource with `status: "pending"`. An excerpt:

```json
{
  "type": "dream",
  "status": "pending",
  "outputs": [],
  "session_id": null,
  "created_at": "2026-04-29T17:04:10Z",
  "ended_at": null,
  "archived_at": null,
  "error": null
}
```

`created_at` already carries a timestamp, `outputs` is an empty array, and `session_id`, `ended_at`, `archived_at` and `error` are all null. The output memory store's ID arrives later, shortly after the dream starts `running`.